**Persistent storage and networking when picking an Agent SDK sandbox**

Persistent storage and networking are two things to check in a sandbox provider for the Claude Agent SDK. Persistent storage is the question of whether the provider offers durable volumes or only ephemeral disk. It matters for the hybrid session pattern, whose containers spin down when idle: that pattern needs durable storage somewhere, either in the sandbox or alongside it. Networking covers support for custom egress rules, outbound proxies, and private VPC peering for regulated environments.